A site reliability engineer is frustrated that her company's AI assistant cannot look at logs during debugging, and she wants an example of an organization that grants more room. At Block, according to Head of AI Capabilities Bradley Axen in an Anthropic interview published October 8, 2026, there is a whole class of day-to-day actions where blocking isn't worth it. Block intentionally lets the model open pull requests (PRs), review code, and query the company's logging systems and analytical databases. Axen said the purpose is to help people move faster. These permissions have limits: Block still leaves merges to main and deploys to production up to people, with two humans approving each deploy of an agent's code change.